**Finding out how a Synapse file was produced**

*I inherited an analysis that uses a file from Synapse, and nobody here remembers how it was processed. Is there a way for Claude to trace that?*

What you are after is provenance, the record of past data processing, and the Synapse.org connector lets Claude retrieve it for entities in Synapse. For a single file, ask "What's the processing history for file syn51543273?" To see what a dataset came from, ask "Show me the data lineage and upstream dependencies for the dataset syn68719289." Substitute your own item's syn identifier. The project's access controls apply here as they do to other data retrieved through the connector.